**Q: Isn't `allowed_hosts` just for the sandbox? I left it empty under `limited` networking and expected my Managed Agents agent to keep searching the web.**

That changed on October 7, 2026. From then on, a Claude Managed Agents cloud environment with `limited` networking also applied its `allowed_hosts` list to the `web_search` and `web_fetch` tools. With no hosts listed, neither tool returns a page or a search result.

When hosts are listed, the tools treat unmatched hosts differently. A `web_fetch` call for a URL on such a host gives the agent a `url_not_allowed` error result, while `web_search` leaves results from that host out. Environments with `unrestricted` networking and self-hosted environments don't limit these tools.